Claude in Microsoft Foundry, in its generally available form hosted on Azure, works with Azure's own controls in three areas: authentication, billing, and governance. Anthropic describes these as the controls that a customer's teams already use. An organization that manages access and billing through Azure therefore uses Claude through those same arrangements.